Two conditions must both hold before you adopt an existing plugin as the result of a create that failed unclearly in Claude Platform's Plugins API: the plugin belongs to you, and it was not created before your first attempt. You judge them by fetching the plugin and reading `created_by` and `created_at`. The ID to fetch comes from the resent Create a plugin request, in `details.plugin_id`, when that request returns `409 plugin_name_taken` and includes the field.